Two is the largest number of certificate authorities (CAs) that one Claude Enterprise MCP tunnel can hold. The number matters when planning a tunnel that several clusters serve, because every install of the tunnel stack that has a setup token contributes a CA, and replacing a CA needs room under the same ceiling. All installs of the tunnel count against this one two-CA limit together.